An intern's weekend prototype, running in the same Azure tenant as a newspaper's crossword-clue generator, called Claude successfully on its first try, although nobody had granted it access. The access rule written for the crossword service checked only the tenant and the intended recipient.

Workload Identity Federation exchanges a Microsoft Entra token for a Claude API access token when a federation rule's `match` block passes. Every identity in the tenant can request a token for the registered Claude API audience, so `audience` and `tid` do not pick out one workload. A rule without an `oid` (or `azp`/`appid`) match authorizes every managed identity and service principal in the tenant. A wildcard or partial-GUID `subject_prefix` has the same effect.

The repair adds the generator's full object ID:

```json
"match": {
  "audience": "<APP_ID>",
  "claims": { "oid": "<OBJECT_ID>", "tid": "<TENANT_ID>" }
}
```